A product counsel supporting several launches cannot check agency publications herself each week, yet she wants to hear when a change touches one of her company's written policies. In the regulatory-legal plugin of Anthropic's claude-for-legal repository, the `reg-change-monitor` agent does this watching. It follows the regulatory feeds, and when a change matches something in her policy library, the indexed collection of internal policies, it flags that change for a gap-check.

The condition matters: the flag depends on a match with the library, so the policies have to be connected and indexed, which the plugin's setup interview handles. The materiality threshold set in that interview also feeds the agent, acting as the filter for whether a development shows up immediately, in the weekly digest, or not at all.